# Worked example: triaging an incoming letter

An in-house lawyer has received a cease-and-desist (C&D) letter, a demand to stop doing something that rests on an asserted legal right. She uses the cease-desist skill from the IP Counsel (`ip-legal`) plugin in Anthropic's anthropics/claude-for-legal repository. As the skill puts it, receiving a C&D "starts a clock and forces a decision."

She passes the flag and the file path together:

```
/ip-legal:cease-desist --receive ~/Downloads/incoming-cd-acme.pdf
```

This fits the argument form `<--send | --receive> [context, counterparty, or path to incoming letter]`. Had she left the flag off, Claude's instruction would have been to ask one time whether she was asserting or defending, and then to proceed in that mode.

Receive mode needs the letter as a path or as pasted text. From there the skill has Claude assess it, identify her exposure, lay out options and write a triage memo, with routing to matter creation if warranted. The next step depends on the recommendation.

**If the recommendation is a firm response,** Claude is to offer to chain into `/ip-legal:cease-desist --send`, pre-populated with the response context. The skill's cautions about sending a C&D are relevant there: it is a first step toward litigation, the recipient can file a declaratory judgment (DJ) action in a forum it picks, and overbroad or bad-faith assertions can be turned against the sender.

**If the recommendation is to pre-empt** with a DJ action or a TTAB cancellation, Claude is told not to draft it. The work escalates to outside counsel according to the IP litigation row of her practice profile.